**How many resources a Bedrock Managed Agents session can hold**

Eight memory stores is the ceiling for one Claude Managed Agents session on Amazon Bedrock (beta API). S3 folders, S3 files and existing sandbox paths share a separate ceiling of 20, counted across all three types. A session could therefore list 12 `s3_object` files, 5 `s3_mount` folders and 3 `sandbox_path` entries, plus 8 `memory_store` entries. All of them go in the `resources` array of the Create Session request, `POST /anthropic/v1/sessions`. That array is optional, and sending null is the same as leaving it out.